# Troubleshooting: The MCP Registry Cannot Verify a PyPI Package

**Symptom.** Ownership verification does not succeed for a Python MCP (Model Context Protocol) server distributed on PyPI and listed in the MCP Registry, which is currently in preview.

**How the check works.** For PyPI packages, the Registry looks for an `mcp-name: $SERVER_NAME` string in the package README, which becomes the package description on PyPI. `$SERVER_NAME` stands for the server name, the top-level `name` in `server.json`.

**Check the package entry.** In `server.json`, a PyPI package uses `"registryType": "pypi"` with an `identifier` such as `database-query-mcp`. Only the official PyPI registry (`https://pypi.org`) is currently supported.

**Check the name.** The text after `mcp-name:` MUST match the server name. For a server named `io.github.username/database-query-mcp`, writing just the identifier `database-query-mcp` is a mismatch.

**Check what follows the token.** The token needs a boundary after it: a newline, whitespace, an HTML tag, or the comment close `-->`. This line prevents the match, because the sentence-ending period is glued to the name:

```markdown
Registry token: mcp-name: io.github.username/database-query-mcp.
```

**Fix.** Keep the string on its own line or inside `<!-- … -->`. For PyPI, hiding it in a comment is allowed:

```markdown
# Database Query MCP Server

This MCP server executes SQL queries and manages database connections.

<!-- mcp-name: io.github.username/database-query-mcp -->
```

The same boundary rule applies to the README of a NuGet package.